Removing a project-scoped plugin in Claude Code stopped affecting teammates on March 7, 2026. From version 2.1.71, `.claude/settings.json` was left untouched, and the plugin was instead marked as disabled in `.claude/settings.local.json`. The command whose behavior was improved in this way was `/plugin uninstall`, and the change concerned plugins scoped to a project.